Receiving a Claude Messages API reply as Server-Sent Events (SSE) with cURL calls for no separate URL and no extra header. The request still goes to `https://api.anthropic.com/v1/messages` with `Content-Type: application/json`, `x-api-key: $ANTHROPIC_API_KEY` and `anthropic-version: 2026-10-21`. Only the body gains a field, as in this example for `claude-opus-5-6`:

```json
{"model": "claude-opus-5-6", "max_tokens": 64000, "stream": true, "messages": [{"role": "user", "content": "Write a haiku"}]}
```

The added field is `stream`, set to `true`.